An entry in `.mcp.json` shows only that a connector has been configured, not that it is responding. To keep users from being told an integration works when it may not, Claude is instructed to test each connector with a simple MCP (Model Context Protocol) tool call, for example a list or search, before marking it connected. The rule reads, "Never report ✓ based on configuration alone." It comes from the `cold-start-interview` skill of Anthropic's `commercial-legal` plugin (Commercial Counsel, in anthropics/claude-for-legal), which calls a listed connector "available", calls a responding one "connected", and warns that mixing them up destroys trust.